When is an agent's turn really over? A hobbyist building a home automation config fixer on the Claude API needs a rule for when to show the reply and when to keep going.

The main loop of Anthropic's Python orchestration mode example (`claude-opus-5-6`) appends the assistant content to `messages`, then reads `stop_reason`:

```python
if response.stop_reason == "pause_turn":
    continue
calls = any(block.type == "tool_use" for block in response.content)
if response.stop_reason not in ("tool_use", "max_tokens") or not calls:
    text = "".join(
        block.text for block in response.content if block.type == "text"
    )
    return text
```

A `pause_turn` sends the conversation again. A `tool_use` or `max_tokens` stop holding at least one `tool_use` block proceeds to tool handling. Every other case returns the joined text. The loop is bounded by `MAX_MAIN_TURNS`, after which it returns "(hit the main loop turn limit before finishing)".